# How to read a Claude Code plugin eval report

Open the `report.html` that `claude plugin eval` (Claude Code v2.1.269 or later) wrote and work from top to bottom. In the report, the baseline means runs of the same case without the plugin, and `Δ` is the difference between the with-plugin and baseline scores.

1. **Check the verdict line and tiles.** They tell you whether the plugin helped over the suite as a whole. Suite score averages the with-plugin score of each case. Ablation Δ shows how far that average lies above or below the baseline score. Cases gives the number that met the threshold. Perfect runs is the share of with-plugin runs in which all graders passed.
2. **Scroll the case cards.** Every card carries that case's `Δ` and with-plugin score, and a tick on the bar marks the threshold. Look for red left edges, which mark cases with a negative `Δ`.
3. **Look at the runs inside a case.** With-plugin runs are listed first, then baseline runs. Each run names its graders, the pass/fail checks on Claude's output, and gives each a pass or fail chip.
4. **Read the failures.** Failed graders are expanded for you and include an explanation. For an `llm` grader you also see the judge model's votes and the evidence the judge was shown. This is where the reason for a low score appears.
5. **Notice the badges.** A grader labeled `plugin-fired indicator`, for example `tool_used: Skill`, doesn't count toward the score.
6. **Finish with Prompt and Graders.** These sections sit below the runs and display the case's prompt and each grader's rubric or pattern, so you can see what was asked and what counted as good without having the suite.